**Q: After canva-creator has staged everything in HubSpot, how do I see what actually ended up in the queue?**

Claude is told to check and show you. Once all posts are staged, the HubSpot staging reference in the canva-creator skill (Anthropic's small-business plugin) has Claude list the campaign's scheduled posts:

```
GET /marketing/v3/social/posts?status=SCHEDULED&campaignId=<campaign_id>
```

The results are presented as a table with four columns: date, channel, the first 60 characters of the caption, and status. Along with the table, Claude provides the direct link to the campaign in HubSpot, which follows the pattern `https://app.hubspot.com/content/{portalId}/social/campaigns/{campaign_id}`.